**Decision guide: does the Bruno plugin for Claude fit the job?**

Three checks show whether the Bruno plugin, one of the plugins listed in the Claude marketplace, matches what a user wants to do. Each check rests on what the plugin's marketplace listing states.

**1. Is the task one of the four that the plugin covers?**
The plugin works on Bruno API collections. From Claude, a user can discover those collections, inspect them, edit them, and run them. Someone who wants to look over a Bruno collection, make a change to it, and then run it is asking for three of those four actions, so the plugin applies.

**2. Should the collection remain as files on the user's machine?**
The listing says that requests, folders, and environments "stay as plain files on your machine." A user who wants these three parts of a Bruno API collection kept as plain local files gets that arrangement with the plugin.

**3. Is a component that runs locally acceptable?**
The plugin includes a connector, which is also named Bruno. The listing marks this connector "Runs on your computer," so the place where it executes is the user's own computer.

**Reading the answers**

| Question | What the Bruno plugin offers |
|---|---|
| Actions available from Claude | Discover, inspect, edit, and run Bruno API collections |
| Location of requests, folders, and environments | Plain files on the user's machine |
| Included component | The Bruno connector, running on the user's computer |

A user who answers yes to all three checks can select "Add to Claude" on the plugin's page at claude.com/marketplace/plugins/bruno.